**Permissions change after resuming a paused run**

Noor's automation starts Claude Code with `claude -p` and a chosen permission mode. After a pause for human input, the resumed run behaves as though that choice was forgotten.

The pause came from a `PreToolUse` hook returning `"defer"`, and resuming with `-p` treats stored modes in two ways.

For a session in plan mode, Noor passes `--permission-prompt-tool` along with `--resume` so that Claude Code can present the plan for approval. This requires Claude Code v2.1.246 or later, and other conditions also apply.

```text
claude -p --resume <session-id> --permission-prompt-tool <tool>
```

Claude Code doesn't restore any other stored permission mode. It starts in the mode a new `claude -p` run would use, so Noor passes `--permission-mode` or `--dangerously-skip-permissions` again if the deferred session used one.